An email-digest service trims each subscriber's inbox using a rule of thumb, so many tokens per thousand characters, measured long ago on Claude Haiku 4.5. Since the move to Claude Haiku 5.5, reported token counts run above the estimate, although the emails look no longer than before.

The tokenizer explains the gap. A tokenizer splits text into the tokens that a model counts, and Claude Haiku 5.5 (`claude-haiku-5-5`), launched on October 7, 2026, uses one that produces more tokens for the same text. It was listed among the changes that code written for Claude Haiku 4.5 meets when migrating.

The old ratio no longer describes the new model. The developer measures a sample of real digests on Claude Haiku 5.5 and updates the trimming rule and usage forecast from those counts.